A tech lead at a ticketing startup lists three places where problems can hide: pull requests waiting for review, code the agent is writing right now, and code written years ago. He wants a check for each.

Anthropic describes a separate tool for each one around Claude Code. Code Review can check pull requests automatically, in the repositories the team chooses. The security guidance plugin, which is optional, reviews the code Claude writes as it goes. Claude Security, in beta, finds issues in the code a team already has and suggests fixes.

The plans differ here. Code Review comes with the Claude Team plan, while Claude Security for managed vulnerability scanning is one of the features the Enterprise plan adds.